On her first day with a new tool, a product counsel asks for an AI usage policy and gets no draft. She is pointed to a setup step and wonders whether something broke.

Nothing broke. She ran the policy-starter skill from the ai-governance-legal plugin in Anthropic's claude-for-legal repository, and that skill tells Claude always to read the practice profile before drafting. The profile is the file describing her team's AI role, commitments and approvers, stored here:

```
~/.claude/plugins/config/claude-for-legal/ai-governance-legal/CLAUDE.md
```

If that file is unpopulated, the skill tells Claude to stop and direct the user to the plugin's first-run interview:

```
/ai-governance-legal:cold-start-interview
```

The draft is adapted to the profile, which is why it is read first. Once the interview has populated it, she can run `/ai-governance-legal:policy-starter` again.